**Our Google Cloud project already works with Claude Code. Do we need a second project for Claude Desktop and Cowork?**

No, Claude Desktop can reach Claude models through that same Google Cloud project on the Google managed service (Google Cloud's Agent Platform, formerly Vertex AI). Claude Cowork sessions run inside Claude Desktop, so that's the app to configure for them. Ask your IT administrator first, since deploying it to every device is usually their job and may already be done. To try it on a single device, you can enter the same values, your project ID and a region, by hand. Google Cloud bills Claude Desktop usage as Agent Platform usage too.